**How to make someone a workspace admin with curl and the Claude API**

These steps use Create Workspace Member, the Claude API endpoint that adds a User to a Workspace. Its route is `POST /v1/organizations/workspaces/{workspace_id}/members`.

1. Set the shell variable `WORKSPACE_ID` to the ID of the Workspace, and `ANTHROPIC_API_KEY` to your key.
2. Have the ID of the User at hand. This example uses `user_01WxYzAbCdEfGhJkMnPqRsTu`.
3. Send the request with the role `workspace_admin`:

```bash
curl https://api.anthropic.com/v1/organizations/workspaces/$WORKSPACE_ID/members \
    -H 'Content-Type: application/json' \
    -H 'anthropic-version: 2026-10-21' \
    -H "Authorization: Bearer $ANTHROPIC_API_KEY" \
    -d '{
          "user_id": "user_01WxYzAbCdEfGhJkMnPqRsTu",
          "workspace_role": "workspace_admin"
        }'
```

The command sends three headers. `Content-Type: application/json` describes the body, `Authorization` carries the key as a bearer token, and `anthropic-version` is set to `2026-10-21`. For this endpoint, `anthropic-version` is an optional string header.

4. Check the reply. Success comes back as HTTP 200 with a body like this one:

```json
{
  "type": "workspace_member",
  "user_id": "user_01WxYzAbCdEfGhJkMnPqRsTu",
  "workspace_id": "wrkspc_01AbCdEfGhJkLmNpQrStUvWx",
  "workspace_role": "workspace_admin"
}
```

Compare the reply with what you sent. The `user_id` and `workspace_role` values match the two fields of the request body, and `workspace_id` shows the Workspace that the User has joined, here `wrkspc_01AbCdEfGhJkLmNpQrStUvWx`. To add a different person, change `user_id` in the body, and to target a different Workspace, change `WORKSPACE_ID`.